**Why bother serving a skill through MCP? Couldn't I just publish it separately from my server?**

Separate publishing is the problem that the Model Context Protocol (MCP) Skills Extension, SEP-2640 (created 2026-04-23), calls fragmented distribution. Without a convention for shipping a skill alongside the tools it describes, the server and the Agent Skill that teaches an agent to use it are versioned, discovered, and installed independently. Someone who installs your server from a registry gets no signal that a companion skill exists. The extension responds by letting the server itself serve the skill's files as MCP resources. SEP-2640 is Final and kept as a record of the accepted design, with the current MCP specification holding the authoritative requirements.